# Questions and Answers: The Sales Plugin in the Claude Marketplace

**What is it, and where is it listed?**
Sales is a plugin for Claude, and its listing is at claude.com/marketplace/plugins/sales in the Claude marketplace.

**Which parts of selling does it address?**
The listing names five: prospecting, outreach, pipeline management, call preparation and deal strategy.

**Must a CRM be connected before the commands work?**
No. A CRM (customer relationship management system) is optional, because every command functions standalone, relying on web search and on what the user provides. Connecting a CRM, email and other tools makes the commands more capable.

**What counts as user input when nothing is connected?**
A user working standalone can paste notes, upload CSVs or describe the situation.

**How are tools connected, and which ones?**
The connection method is MCP (Model Context Protocol). A CRM, a call transcription platform, enrichment tools and chat can be linked in this way to give the plugin richer context.

**Does the plugin only produce analysis, or can it act?**
It can act on request. When the user asks, the Sales plugin will update records, draft or send email, post to chat and book meetings. For email, both drafting and sending are covered, so a request can stop at a draft or extend to delivery.